On Tuesday morning, Derek's help desk at an architecture practice has a dozen tickets that all say the same thing: "You told us Claude was in Outlook, and I don't see it." Derek uploaded the add-in's manifest file in the Microsoft 365 Admin Center on Monday afternoon and selected Finish deployment, and some colleagues already have the button.

This pattern is within the normal range for Claude for Outlook, the add-in that brings Claude into the Outlook inbox and calendar. After an administrator deploys it from the manifest file, it can take up to 72 hours to appear for everyone. People may also need to restart Outlook before they see it.

Derek replies to the tickets with two points: the rollout window runs until Thursday afternoon, and anyone without the Claude button should close Outlook and open it again.